**Q: Honestly, I tune out when a webinar is nothing but people talking. Does the Anthropic one with Shortcut and Hex show the actual products working?**

It does. The on-demand webinar "Building Products on Claude Opus 4.6 — A Customer Success Story with Shortcut and Hex" includes two live product demos. Shortcut and Hex each demonstrate how they have integrated Claude Opus 4.6 into their product. Anthropic describes these demos as featuring "real workflows and real results." The companies are represented by Nico Christie, Co-Founder and Chief Product Officer at Shortcut, and Olivia Koshy, Product Lead at Hex.